To keep an organization-wide credential out of reach of agent tool calls, make queue and stop requests from somewhere other than the worker host. In self-hosted Claude Managed Agents (beta), the endpoints for queue statistics and for stopping work would also accept the environment key, yet the organization API key used from outside is the advised choice. The variable to leave unset on the worker host is `ANTHROPIC_API_KEY`, since tool calls running there would be exposed to that key.